A recruiter spends most of the day carrying candidate details from email to spreadsheets to hiring notes. A colleague forwards a guide about an AI tool, and the recruiter wants to know whether it was written for someone in that role and what reading it would deliver.

The document is Anthropic's Claude Cowork product guide, and recruiters are named in its audience. It is meant for analysts, PMs, operators, researchers, marketers, recruiters, and anyone else whose day is spent moving information between systems. By the end, the guide says, a reader will have a working understanding of Claude Cowork, six workflows to try today, and pointers for going deeper. Claude Cowork itself is a version of Claude that reads and writes files on the user's computer, uses connected work apps, and runs multi-step tasks on the user's behalf.